Something does not add up for a volunteer contributor to the Model Context Protocol (MCP): cycles last eight months, yet releases come six months apart. In February he also sees roadmap talk about September while the March version is still unpublished, and he wonders whether he has misread the schedule.

He has not. Under SEP-3398, the process proposal accepted on 2026-10-14, successive MCP release cycles overlap by two months. Planning for the next cycle begins 2 months before the current release. On the current release day, that planning ends and the next cycle's Core Maintainer review window opens. From late January to late March, the March release stabilizes while September planning runs. From late July to late September, the September release stabilizes while the following March cycle is planned.